**Ending Transcript and Safety Case copies while keeping the bucket**

You can halt delivery of Transcripts and Safety Cases to your Amazon S3 bucket without taking the workspace off the Enterprise Frontier Safeguards (EFS) beta. As long as Sealed Safety Data continues to arrive in the bucket, both the storage destination and Anthropic's access must remain in place. The Claude Console control for this narrower change is the **Safety Case and Transcript storage** setting, where you choose **Not copied to your storage**.